**New here. I want to call the Claude Tag API to manage Slack settings. Do I make the key in the Claude Console?**

No. The Claude Tag API is not available to Claude Platform (Claude Console) organizations. It is a beta API for Claude Enterprise organizations, and its credential comes from claude.ai.

Ask your organization's primary owner to create an Admin API key in claude.ai with the `read:claude_tag` or `write:claude_tag` scope. The primary owner is the one who creates it, so plan on involving that person. With the key in hand, call the `/v1/organizations/claude_tag/` endpoints and include the `experimental-claude-tag-2026-10-21` beta header. Those endpoints read and change Claude Tag settings on Slack channels and Slack workspaces.